**Shaping a message bubble**

To round the corners of a message bubble separately in the Claude Desktop app's Code tab, a Claude Code mod (v2.1.329 or later) lists four numbers, starting at the top left and continuing to the top right, bottom right, and bottom left. In this JavaScript, the `4` belongs to the bottom-left corner:

```javascript
await $.theme.set({ style: { AssistantMessage: { radius: [18, 18, 18, 4] } } })
```

The property is `radius`. It's one of the box properties of `style`, together with `backgroundColor`, `borderColor`, `borderWidth`, `shadow`, `fill`, and padding values like `padding` and `paddingTop`.